**Q: Steps to swap in a renewed SSO credential for Claude?**

The same procedure covers a SAML X.509 signing certificate and an OpenID Connect client secret from your Identity Provider:

1. Open your settings: claude.ai/admin-settings/organization for Team and Enterprise plans, or platform.claude.com/settings/identity for Claude Console.
2. In the **Authentication** section, click "Manage SSO."
3. Update the credential. For SAML, click "Edit" in **Metadata configuration** and update the certificate information. For OpenID Connect, replace the client secret with the new one.
4. Save your changes.
5. Click "Test sign-in" on the same page to confirm everything works.

Do this before the old credential expires if **Require SSO** is on, since an expired one blocks all single sign-on (SSO) logins, including yours.